Creating the key is the customer's job when an organization wants certain stored Claude data encrypted under its own control. The organization makes the key inside its own AWS KMS, its own Google Cloud KMS, or its own Azure Key Vault, and Anthropic then uses it for encryption at rest. Those three are the key services supported by customer-managed encryption keys (CMEK), although some Claude products are tied to one of them.